Last week someone at a translation agency tidied up the wording of a sensitivity label, and newly labeled files stopped triggering a rule in the Claude Office add-in. The agency's IT lead finds that the rule in `access_policies` was written with `mip_label_name`.

That identifier compares the label's display name character for character, case-sensitive and with whitespace included, as the labeling client wrote it in that user's locale. A rename breaks the match. For this reason the access-policies command of the claude-for-msft-365-install plugin recommends matching on GUIDs and using names only for the parent-group case, where a name prefix catches sublabels added later under one parent label.

The IT lead replaces the name with the label's GUID, which stays stable across renames and locales:

```json
{ "type": "mip_label_guid", "equals": "<guid>" }
```